**`GetAvailableSpokenLanguageList()` and `GetAvailableTranslationLanguageList()`**

`GetAvailableSpokenLanguageList()` and `GetAvailableTranslationLanguageList()` are the calls that give a Windows Zoom Meeting SDK app the full list of languages supported for the meeting, one for spoken languages and one for translation languages. The captions guide in the Zoom plugin (anthropics/knowledge-work-plugins) recommends them alongside its table of language IDs for `SetMeetingSpokenLanguage()` and `SetTranslationLanguage()`, a table that covers common languages such as 0 for English and 8 for Korean.